Quilters using a desktop pattern editor export their layout as `quilt.png`, and the developer wants a button that asks Claude to describe the color arrangement. The file exists only on the user's drive and has no web address to point at.

The Claude API accepts the image inline, as base64 text. With the C# SDK, `File.ReadAllBytes` loads the file, `Convert.ToBase64String` encodes the bytes, and the resulting string becomes `Data` on a `Base64ImageSource`. Set `MediaType` beside it, which is `MediaType.ImagePng` for this file. The complete program below sends it to `claude-opus-5-6`.

```csharp
using System;
using System.Collections.Generic;
using System.IO;
using Anthropic;
using Anthropic.Models.Messages;

AnthropicClient client = new();
string data = Convert.ToBase64String(File.ReadAllBytes("quilt.png"));

var response = await client.Messages.Create(new MessageCreateParams
{
    Model = "claude-opus-5-6",
    MaxTokens = 1024,
    Messages =
    [
        new UserMessageParam
        {
            Content = new List<ContentBlockParam>
            {
                new ImageBlockParam { Source = new Base64ImageSource { Data = data, MediaType = MediaType.ImagePng } },
                new TextBlockParam { Text = "Describe the color arrangement." },
            },
        },
    ],
});
```